The "show reasoning" panel in Lena's maths tutoring app went empty after she moved her TypeScript Agent SDK agent from Claude Opus 4.6 to Claude Opus 4.7. The answers still arrive, but there is no thinking text to show.

The cause is the optional `display` field of `ThinkingConfig`, the SDK type that controls Claude's thinking. It takes `"summarized"` or `"omitted"`, and on Claude Opus 4.7 and later the API default is `"omitted"`. Setting `"summarized"` brings thinking content back in `thinking` blocks:

```typescript
const config: ThinkingConfig = { type: "adaptive", display: "summarized" };
```

There is an exception on providers such as Amazon Bedrock and Google Cloud's Agent Platform. For earlier models that it recognizes, namely Opus 4.6, Sonnet 4.6, Haiku 4.5 and older ones, Claude Code doesn't pass `display` there, and those models use their default.